While writing tests for a gardening advice app, a developer wants to know what each file operation should say when the target is missing. The app uses the Claude API memory tool, whose commands are run by the application's handler, and the recommended wording differs by command.

The `view` command returns `"The path {path} does not exist. Please provide a valid path."` with no prefix. The `str_replace` command uses that same text with a prefix: `"Error: The path {path} does not exist. Please provide a valid path."`

Both `insert` and `delete` use a shorter form, `"Error: The path {path} does not exist"`. The `rename` command names the item being moved: `"Error: The path {old_path} does not exist"`.

These strings are recommendations. Claude reads whatever text the tool result contains, so the app can return different wording if it needs to.